**Two red underlines in a flashcard maker**

A flashcard app built on Claude Opus 5.6 is trying out an undocumented option. The build now fails in two places: where the option is sent, and where an unlisted property of the reply is read. The developer is tempted to strip the types from the whole file.

A targeted comment is enough. With the Anthropic TypeScript SDK, `// @ts-expect-error` placed on the line above covers either case:

```typescript
const message = await client.messages.create({
  max_tokens: 1024,
  messages: [{ role: "user", content: "Hello, Claude" }],
  model: "claude-opus-5-6",
  // @ts-expect-error baz is not yet public
  baz: "undocumented option"
});

// @ts-expect-error this property is undocumented
console.log(message.baz);
```

Here `baz` is a placeholder name. For the response side there is an alternative: cast the response object to the type you need. Both approaches work because the SDK doesn't validate requests against their types at runtime and doesn't strip extra response properties.